**Q: Which prompts start the scraper builder and the MCP tools in the Bright Data plugin?**

The plugin's Claude marketplace listing gives one example for each. This prompt launches the guided scraper builder in Claude Code, a skill with a 6-phase workflow for creating production-ready scrapers:

```
Build me a scraper for product listings on this site
```

A second prompt orchestrates the full suite of 60+ MCP (Model Context Protocol) tools for complex data collection workflows:

```
Use Bright Data MCP to search and scrape results about renewable energy
```

The Bright Data listing offers these as prompts to try, with renewable energy serving as a sample topic. It describes the MCP tools as being for advanced browser automation and data collection.